Every Monday morning, a sales operations analyst named Farah exports deals from the customer relationship management (CRM) system, trims the spreadsheet and pastes a summary into the team's channel. When she is on leave, nobody posts it.

Claude Tag, which is Claude added to a channel as @Claude, can take this over when the CRM is connected to the channel. It can post a pipeline digest or review from the CRM on a schedule, such as every Monday. A scheduled job like this is called a routine. Farah asks for it in the channel: "@Claude post a pipeline digest from the CRM here every Monday." The routine does not depend on Farah to manage it, because anyone in the channel can later list it or disable it by name.